**Comment targets in an html-plan page**

A comment target, in the html-plan plugin, is a part of the plan page on which the reader can leave a comment. The html-plan blocks reference states that everything the reader can see is one. It lists claims, code lines, call rows, arrows, `data-ref` elements in mockups, quotes, notes and list items. The author of the page writes nothing extra to make these parts accept comments.